**Four mistaken beliefs about Claude's memory tool, corrected**

The memory tool gives Claude a directory of files, `/memories`, that persists between sessions and is stored by the developer's own application. These misreadings of its availability are easy to make.

**"On AWS there is a single way in."** There are three. Amazon Bedrock, Amazon Bedrock (bedrock-runtime) and Claude Platform on AWS each support the memory tool, and each does so through the Messages API for all models.

**"Several APIs are listed, so any of them will do."** The support table for the memory tool has exactly one row. That row names the Messages API, gives its status as Available and gives its models as all models. No other API appears there.

**"Only certain models can use memory."** Availability does not depend on the model. An application can pair the memory tool with `claude-opus-5-5`, `claude-sonnet-4-6` or `claude-haiku-4-5-20251001`, among others, since the Messages API offers it for all models. The place where the model does count is zero data retention (ZDR): the tool is ZDR eligible, but restrictions apply to Covered Models.

**"The Covered Models caveat is attached to every data handling status."** It is attached to one of the two. The ZDR status carries the Covered Models restriction. The HIPAA status of the memory tool is the single word "Eligible", and it lists no qualifier and no extra details.